**Troubleshooting the orchestrator-workers recipe (Claude Cookbook, Python)**

This entry covers the Claude Cookbook recipe published December 19, 2024, in which an orchestrator LLM delegates subtasks to worker LLMs.

**The code does not run, or calls fail to authenticate.** Confirm the prerequisites: Python 3.9 or newer, the SDK installed through `pip install anthropic`, and the key exported with `export ANTHROPIC_API_KEY='your-key'`. The recipe's `util.py` helpers take `ANTHROPIC_API_KEY` from the environment, so the variable has to be set where the code runs.

**`ValueError: Missing required prompt variable: ...`** The recipe's prompts are templates, filled at runtime with variables such as `task` and `context`:

```python
try:
    return template.format(**kwargs)
except KeyError as e:
    raise ValueError(f"Missing required prompt variable: {e}") from e
```

The message means that a placeholder in the template received no value. Supply the named variable or remove the placeholder.

**A worker's result is an error string.** The implementation validates every worker response so that empty output is caught and handled:

```python
worker_response = llm_call(worker_input, model=self.model)
worker_content = extract_xml(worker_response, "response")
if not worker_content or not worker_content.strip():
    worker_content = f"[Error: Worker '{task_info['type']}' failed to generate content]"
```

Two helpers feed this check. `llm_call(prompt, system_prompt="", model="claude-sonnet-5-5")` returns Claude's reply as text, and `extract_xml(text, tag)` applies a regex to extract the content of an XML tag. Validation looks at the extracted content, so verify that the worker prompt asks for the answer inside `<response>` tags.